An airline-catering team is scripting how its agent's credential for a supplier portal gets stored. The developer copied the `<<<"$body"` ending that her other `ant` commands use. For this command it is the wrong form.

In Anthropic's `ant` CLI, `ant beta:vaults:credentials create` (a beta Managed Agents resource) has a required `auth` field that holds a secret. A here-string, the `<<<` syntax in bash and zsh, can write the body to a temp file. Pipe it with `printf` instead, where `...` stands for the command's remaining flags:

```sh
printf '%s' "$body" | ant beta:vaults:credentials create ...
```

Pipes are normally discouraged because `ant` waits at most 10 ms for stdin and may send a request without its body. Here `auth` is required and sits in the body, so if `ant` misses the piped body, it stops and sends nothing.